`user.tool_result` and `agent.tool_result` are both event types that can carry the result of a built-in tool call in Claude Managed Agents on Amazon Bedrock. Either one may appear, so client code should handle both. The advice covers four endpoints, two for sessions and two for session threads:

```
GET /anthropic/v1/sessions/{session_id}/events
GET /anthropic/v1/sessions/{session_id}/events/stream
GET /anthropic/v1/sessions/{session_id}/threads/{thread_id}/events
GET /anthropic/v1/sessions/{session_id}/threads/{thread_id}/stream
```